**Status code 400 in Files API responses**

HTTP 400 is the status shared by five common Files API errors on the Claude Platform. It is returned when a file's type doesn't match the content block that references it, when someone tries to download a file that was uploaded, when a file is larger than the context window, when a file name is invalid, and when an organization has reached its 1 TB storage limit. Two other common failures have their own codes: 404 for a `file_id` that doesn't exist or can't be accessed, and 413 for a file above 500 MB.